`./scripts/lint` and `./scripts/test` are the two scripts that CI runs in the anthropic-sdk-rust repository, and its `CLAUDE.md` tells contributors to run them before they push:

```
./scripts/lint
./scripts/test
```

For a quick, targeted check during work, it is fine to call the tools behind these scripts directly. A default run never calls a real endpoint. Any test that would call one is skipped unless an environment variable turns it on.